# Find-Replace Compared with the deck-refresh Search

A find-replace command matches one string. The deck-refresh skill, from the pitch-agent plugin in Anthropic's anthropics/financial-services repository, asks Claude to match a number in whatever form it takes when an existing presentation is updated. The figures below are the skill's own illustrations.

| Kind of variant | Forms of the same value |
|---|---|
| Scale | `$485M`, `$0.485B`, `$485,000,000` |
| Precision | `$485.0M`, `~$485M` |
| Unit style | `$485MM`, `$485 million`, `485M` |
| Embedded | "revenue grew to $485M", "a $485M business", axis labels |

Suppose a deck shows `$485M` on slide 3, `485` on the chart axis of slide 8, and `$485.0 million` in a footnote on slide 15. These are three instances of one number, and find-replace misses two of them.

**Where each approach looks.** A string search succeeds only where the text matches. The skill has Claude read every slide and check a list of hiding places: text boxes, table cells, chart data labels and axis labels, chart source data, footnotes, source lines and small print, and speaker notes if the user cares about those.

**How each treats a chart.** Chart source data means the numbers that drive the bars, as distinct from the labels printed on them. Claude is told to update the underlying series values so that bars or lines actually move, because changing a label without its data leaves a chart that lies.

**What each produces.** Find-replace alters the file, whereas the search in Phase 2 of the skill produces a list. For every old value, the list records each location, the exact text found there and what it will become. That list is the plan that the user sees.